**The `tools` parameter of the Claude API**

`tools` is a top-level request parameter that specifies client tools. A user-defined tool in it has these fields:

- `name`: the tool's name.
- `description`: detailed plain text covering what the tool does, when it should be used, and how it behaves.
- `input_schema`: a JSON Schema object that defines the parameters the tool expects.
- `input_examples`: an optional array of sample input objects that show Claude how to use the tool.